`parameterSchema` is the JSON Schema that defines an action template's parameters in the action-creator skill of Anthropic's email-agent demo (claude-agent-sdk-demos repository). Action templates describe one-click email operations. The schema has `type: "object"` and a `properties` map, where each parameter gets a `type` (string, number or boolean) and a `description`. A parameter may add a `default`, or an `enum` list that acts as a dropdown. The `required` array names the mandatory parameters.

```typescript
parameterSchema: {
  type: "object",
  properties: {
    emailId: {
      type: "string",
      description: "Email ID to process"
    },
    daysOld: {
      type: "number",
      description: "Number of days old",
      default: 30
    },
    priority: {
      type: "string",
      description: "Priority level",
      enum: ["P0 - Critical", "P1 - High", "P2 - Medium", "P3 - Low"]
    },
    sendNotification: {
      type: "boolean",
      description: "Send notification when complete"
    }
  },
  required: ["emailId", "priority"]
}
```